**Q: Which exception do I catch for a timed-out Claude call in Python? And should I write my own retry loop around it?**

Catch `anthropic.APITimeoutError`, which the Anthropic Python SDK raises when a Claude API request times out. The SDK already retries timed-out requests according to `max_retries`, which defaults to 2, so check whether adjusting that setting covers your need before adding a loop.

```python
import anthropic

client = anthropic.Anthropic(timeout=20.0)

try:
    client.messages.create(
        model="claude-opus-5-6",
        max_tokens=1024,
        messages=[{"role": "user", "content": "Hello"}],
    )
except anthropic.APITimeoutError:
    print("The request timed out")
```

If you prefer to manage retries yourself, setting `max_retries=0` switches off the built-in ones.